**Q: Do both Amazon Bedrock endpoints offer the same Claude models? I'd like to standardize on `bedrock-mantle` and never think about the other one.**

They don't. Amazon Bedrock has `bedrock-mantle`, which serves Claude through the Messages API, and `bedrock-runtime`, which hosts the `InvokeModel` and `Converse` APIs. Some Claude models appear only on the second. Claude Fable 5.2 and Claude Mythos 5.2, for example, are served on `bedrock-runtime` alone, so a project built purely on `bedrock-mantle` can't call them there.

When a model is absent from the `bedrock-mantle` list of supported models, check the `bedrock-runtime` model list before concluding that Bedrock lacks it. The AWS documentation page "Endpoint availability by models" shows which endpoint serves each model.